**Comparison: drafting with Claude and building with Claude in Anthropic's marketing teams**

Austin Lau, a growth marketer at Anthropic, has a view of how his profession uses AI. "Most marketers probably approach AI in the same way, where they just see it as a way to help streamline things like writing copy or brainstorming," he says in Anthropic's article of January 26, 2026. What they have not really thought through, according to Lau, is which areas of their workflow tools like Claude can truly be embedded in. Four of the team results that Anthropic reported in the same article can be sorted into writing tasks and things that a team built.

**Drafting text**

Two teams reported gains from writing work. Influencer Marketing had Claude write scripts for influencers and podcasts, which Anthropic said freed up 100+ hours per month to focus on higher-value work. For Customer Marketing the documents were case studies: a draft took 30 minutes instead of 2.5 hours, and the reported saving was 10 hours per week.

**Building something**

Two other teams were described as having built a workflow or resource. Digital Marketing built web development workflows, and Anthropic credited them with increasing team productivity by 5x year-over-year. Partner Marketing built self-serve event enablement for Sales, which cut the time spent on trade show prep by 40%.

**How the numbers differ**

Both drafting results were stated in hours, one per month and the other per week. Both building results were stated in relative terms, as a 5x multiple and a 40% reduction.